A new controller at a logistics startup needs last spring's Claude bills and also wants future ones to reach her, not only the cofounder who set up the account. Her stopgap has been asking him to forward whatever he finds.

For a Claude Team plan purchased directly on the web, Anthropic automatically emails the invoice to the organization's billing email address or addresses after each charge. The cofounder can pull up the past ones by searching that inbox for the subject line "Your receipt from Anthropic."

Getting the controller onto the distribution takes a request to Anthropic's Support team, which handles both changing the billing email address and adding more recipients. The startup can ask Support to replace the cofounder's address with hers or to add her as a further recipient, which ends the manual forwarding.